Skipping the internal code execution step of Claude's `_20260209` web search tool is sometimes a choice and sometimes an obligation. It is an obligation on any model without programmatic tool calling support, where a `_20260209` web tool sent without the setting draws a validation error that says to add it. In both cases the fix is to permit only direct calls by Claude, which is what the `"direct"` value of `allowed_callers` does:

```json
{"type": "web_search_20260209", "name": "web_search", "allowed_callers": ["direct"]}
```